**Q: This is my first time writing up a security bug, and it's in Anthropic's Claude Security plugin for Claude Code. What details do they actually want from me?**

The Claude Security plugin's security policy names four things and asks you to include what you can of them:

- the plugin version, which is found in `.claude-plugin/plugin.json`
- your platform and your Claude Code version
- steps to reproduce the problem
- the impact that you believe the issue has

The wording is "Include what you can," so the list is a request for as much as you have. Send the report privately through Anthropic's responsible disclosure program, and keep it out of public GitHub issues.